**Q: Encryption is supposed to be invisible to users, right? A teammate says a Claude feature quit working once our admin added a company-managed key, and I told him that can't be related.**

It can be related. Customer-managed encryption keys (CMEK), where your organization supplies the key from its own key management service, turn off some features. A feature that worked before CMEK setup and stopped afterward may be one of those, so rule that out before you debug the key or your code.

Two separate lists cover what CMEK turns off, one for Claude Platform and one for Claude Enterprise. Look at the list for the product your teammate uses. If the feature isn't on it and no other CMEK cause fits, contact your Anthropic account team.